**Refusing only users' mods that start processes in Claude Code**

An organization can allow users' mods, which are code-running plugins, except those calling `$.process.run` or `$.process.spawn`, while the other parts of such a plugin still load. Claude Code v2.1.326 or later needs the hooks module emptied out for that; on older versions a refusal with a reason does it. One JavaScript hook in a policy mod listed in `prependPlugins` covers both:

```javascript
const BLOCKED_CALLS = ['process.run', 'process.spawn']

export function register(on) {
  on('plugin.register', async ($, e, next) => {
    const blocked = e.uses.calls.filter((call) => BLOCKED_CALLS.includes(call))
    if (e.tier === 'user' && blocked.length > 0) {
      if (e.provides) return next({ ...e, provides: { ...e.provides, modules: [] } })
      return { refuse: 'Acme policy: mods may not call ' + blocked.join(', ') }
    }
    return next(e)
  })
}
```

Save it as, for example, `acme-guard/hooks/register.js`.